**Q: In Java I've always wrapped text blocks in `ContentBlockParam.ofText(...)` before adding them to a system message. Is that still right with Claude SDK v3?**

No, pass the text block unwrapped. Java SDK v3 (API version `2026-10-21`) gives system messages a separate content class, `SystemMessageParam.Content`, and `addSystemMessage` now takes it. The blocks inside are `TextBlockParam` objects, where v2 used `ContentBlockParam`:

```java
// Before (v2)
builder.addSystemMessageOfBlockParams(List.of(ContentBlockParam.ofText(textBlock)));

// After (v3)
builder.addSystemMessageOfBlocks(List.of(textBlock));
```

Beta code uses a different block type, `BetaSystemMessageParam.Content.SystemMessageContentBlock`. You create those blocks with `ofText`, `ofToolAddition`, or `ofToolRemoval`.